A logistics team has no test set and two subagents that always run together. Its tech lead plans to combine them and asks whether that path has been tried for real.

The README of the single agent loop kit (anthropics/single-agent-loop-kit) says it has not. Its list of what was not run on a real model has five items: the merge and upkeep steps, the finished `single_loop/` version of the support-desk example, tasks t18 and t19, starting from a repo with no eval, and the kit on any system other than the example. Her plan touches three of these, namely the merge step, a repo with no eval, and her own system. The README adds that the skill's wording changed after the second of the two real runs, and that no session has followed the reworded steps yet.